Tiers 0 through 4 in a preserved-thinking migration label the causes of edits that can invalidate `thinking` blocks on Claude API models such as Claude Fable 5.2. Tier 0 is not an edit, 1 is accidental, 2 is fixable, 3 is recurring and 4 means stop. A conversation never receives a tier, because the rating is a property of the cause. Fixes are ranked by tier first, and reasoning lost orders only the causes that share a tier.